**Q: When an MCP server sends my client a URL for the user, can I fetch the page title for a nice preview card, or open it right away to save a click?**

Neither is allowed. For URL mode elicitation, in which a server directs the user to an external address, the Model Context Protocol 2026-07-28 specification puts three firm rules on clients. The client MUST NOT automatically pre-fetch the URL or any of its metadata, which rules out the automatic preview. It MUST show the full URL so that the user can examine it before consenting. It MUST NOT open the URL until the user gives explicit consent.

These rules help prevent users from unknowingly clicking malicious links.